**Q: Trying my first session on self-hosted Claude Managed Agents in Kubernetes. Which environment name do I use, and how can I tell which pod ran my command?**

Use `default`, the environment that the Helm charts create, where the quickstart's session step has `compose-sandbox`. Ask the agent to run `hostname`, and it replies with the name of the pod that ran the command. Look for that name in another terminal:

```bash
kubectl -n cma get pods
```

It's listed beside the dispatcher's pod. By default, the sandbox pod goes away about 5 minutes after the agent's turn ends, so if it's missing, ask for `hostname` again. Press Ctrl+C to leave the chat. These names apply to a new install.